Passing a raw `IO` descriptor to a file upload parameter, such as `file:` in `anthropic.files.upload`, is allowed by the Anthropic Ruby SDK but comes at a cost: retries are disabled for that request. The library has no way to determine whether the descriptor refers to a file or to a pipe, and rewinding a pipe is impossible. Other accepted upload values include raw contents, a `Pathname` and a `StringIO`.